**My check for "does this user use Cowork" tests whether the Cowork block is null, and it says everybody does. Claude Enterprise Analytics API, user activity.**

The test can't work, because that block is never a `null` object. Per-product metric objects, such as Cowork or Office Agent metrics on a user-activity record, are present on every record, and an unused product shows zero counts. Look at the counts inside the object instead.

Two details affect that logic. Individual fields inside these objects can be `null`, meaning the value is not available, so don't read them as zero. Chat and Cowork unified (Cowork's features inside claude.ai chat) is the one exception to always-present blocks: on deployments that do not offer it, its fields are left out of the response.